Every few seconds, a supplier-vetting portal for a furniture importer requests the full list of helper agents just to see which ones changed state. The developer would rather be told.

With Claude Managed Agents (beta), the session stream the portal already reads announces the lifecycle of each thread, the separate event stream in which one agent runs:

| Event | What happened |
|---|---|
| `session.thread_created` | A new thread exists |
| `session.thread_status_running` | It started activity |
| `session.thread_status_idle` | It awaits input or paused at the shared budget; inspect `stop_reason` |
| `session.thread_status_rescheduled` | It is rescheduling after a retryable error |
| `session.thread_status_terminated` | It terminated |

All five carry `session_thread_id` and `agent_name`, so the portal can key its state on the id and display the name. This view is condensed: it doesn't include every subagent tool call, which requires the per-thread endpoints.